An event-ticketing help bot serves a stadium operator that has sent a new S3 bucket name, a region and an AWS account ID. The bot's developer wants to register them from a Python script.

The Python SDK does this for Enterprise Frontier Safeguards (EFS) on Claude Platform through its `beta` Admin API namespace:

```python
client = anthropic.Anthropic()

storage = client.beta.organization.external_storage.create(
    display_name="Example Co retention",
    user_profile_id="uprof_011CZkZCu8hGbp5mYRQgUmz9",
    provider_config={
        "type": "aws",
        "account_id": "444455556666",
        "bucket_name": "exampleco-claude-retention",
        "region": "us-east-1",
    },
)

print(f"id: {storage.id}")
print(f"status: {storage.status.type}")
```

The operator's values replace the samples. `user_profile_id` must be sent now, since it can't be added later and its absence can let other customers' data into the bucket. For Google Cloud Storage, the request stays the same but carries a `gcp` `provider_config`, spelled `providerConfig` in Java and PHP and `ProviderConfig` in C# and Go.